# Specification: what a conversation store must preserve for Claude API thinking replay

This specification covers a storage layer that saves Claude API message history and rebuilds requests from it. The goal is that replayed `thinking` blocks pass the preserved-thinking *prefix check*, the API's test that the conversation ahead of a block has not changed.

## The store may normalize

1. **Content shape.** A plain string and a single text block with the same text are equivalent:

```json
{"role": "user", "content": "Summarize the log."}
{"role": "user", "content": [{"type": "text", "text": "Summarize the log."}]}
```

2. **Whitespace.** Leading or trailing whitespace of a text block is ignored, and so are text blocks that hold only whitespace.
3. **JSON details.** Key order does not matter, and `1` matches `1.0`.
4. **Media links.** An image or document URL may be re-signed or rotated when the request is rebuilt, provided that it still serves identical bytes.

## The store must keep verbatim

5. **Mid-conversation system messages.** A `role: "system"` message in the middle of the history passes the check when it stays at its position and is replayed word for word.
6. **Cleared turn-scoped messages.** These follow the same rule: they are left in place and sent unchanged.

## The store must filter

7. **Turns with a `fallback` block.** From the first replay of such a turn onward, the store omits the `thinking`, `redacted_thinking`, client-side `tool_use` and unpaired `server_tool_use` blocks that precede the final `fallback` block. The `fallback` block itself keeps its original position. This omission does not break the prefix check. Anthropic's guidance on refusals and fallback holds the full list of blocks to omit.